For months, a veterinary-clinic scheduling app has wrapped every call to Claude in a hand-written stopwatch that prints elapsed time to a log. The company is now weighing a move between cloud providers, and the developer wants a replacement that will survive the move.

OpenTelemetry tracing in the Anthropic SDK fits. The SDK can emit a span, a record of one operation, for each request that it sends. For the Messages API this is available on all seven supported platforms:

- Claude API
- Claude Platform on AWS
- Claude Models on Google Cloud (Anthropic managed)
- Amazon Bedrock
- Amazon Bedrock (bedrock-runtime)
- Claude Models on Google Cloud (Google managed)
- Microsoft Foundry

In Python, she installs both packages and registers a tracer provider before the first call:

```bash
pip install --upgrade anthropic
pip install opentelemetry-sdk
```

Her application's OpenTelemetry exporter then sends the spans to her observability platform.